**Q: Under the contributor agreement for the Anthropic SDK for Rust, what happens to someone who sues over patents in the contributed code?**

That party loses the patent licenses it received. Section 3 of the Individual Contributor License Agreement v2.2 for the Anthropic SDK for Rust applies when any entity institutes patent litigation against the Contributor or any other entity, alleging that the Contribution, or the Work it was contributed to, constitutes direct or contributory patent infringement. The Work here means products owned or managed by Anthropic, PBC. A cross-claim or counterclaim in a lawsuit counts as such litigation. Any patent licenses granted to the suing entity under the Agreement for that Contribution or Work then terminate as of the date the litigation is filed.